Both `web_fetch` and `web_search`, the web tools of the Claude Managed Agents (beta) agent toolset, are disabled in Anthropic's minimal Java example:

```java
.addConfig(BetaManagedAgentsWebFetchToolConfigParams.builder().enabled(false).build())
.addConfig(BetaManagedAgentsWebSearchToolConfigParams.builder().enabled(false).build())
```

Set `enabled` to true on one of them only if the job, as it was described, needs the web. A job that is general-purpose or open-ended keeps them off. In that case, tell the user how to switch them on.